Last month's run took forty minutes, so a car-rental company's developer set a script to collect Claude's branch-feedback summaries exactly one hour after submitting them. This month the script found the job still running.

A fixed delay doesn't match how the Message Batches API, Claude Platform's asynchronous bulk interface, behaves. Processing time depends on the size of the batch, current demand, and the developer's own request volume. Many batches complete sooner, but processing might take up to 24 hours, and completion isn't guaranteed: a batch can expire without finishing in that time.

The script should poll the batch's status and retrieve results once processing has ended. It should also handle expiry. Each request's `result` field can read `expired`, and the script can gather those requests and submit them again.